**Q: Is the MCP Progressive Disclosure WG still alive, and what would cause it to shut down?**

Its current lifecycle status is Active Exploration. The Progressive Disclosure Working Group, which studies how Model Context Protocol (MCP) primitives such as Tools, Resources, Prompts and Tasks could be organized beyond flat lists, has three retirement criteria:

1. The problem space is resolved, meaning conventions are established or the work is absorbed into other working groups.
2. Participation is insufficient to maintain momentum.
3. The community reaches consensus that grouping doesn't belong in the MCP protocol's scope.

Retirement can therefore follow from success, from low participation, or from a decision that the topic sits outside the protocol.